**Five mistaken assumptions about the Claude API Java SDK**

*"Since there is a Java SDK, the Agent SDK must work in Java too."* It does not yet. Java developers have the Claude API and beta tool use with annotated classes, and the Agent SDK is not available for the language so far.

*"All the classes are in one big package."* Types are spread across several packages under `com.anthropic`. Clients are in `client` and `client.okhttp`, JSON types in `core`, and exceptions in `errors`. The `models` branch divides further: `models.messages` (non-beta requests and responses), `models.messages.batches` (Batch API), `models.beta` (beta flags) and `models.beta.messages` (beta-endpoint types).

*"Batch classes sit beside `Message`."* They are one level deeper. `MessageBatch`, `MessageBatchIndividualResponse`, `BatchCreateParams` and `BatchResultsParams` are imported from `com.anthropic.models.messages.batches`.

*"`StreamResponse` is directly in `com.anthropic.core`."* Its fully qualified name includes an `http` segment:

```java
import com.anthropic.core.http.StreamResponse;
```

*"MCP servers and context editing work through `client.messages()`."* The MCP connector and context editing both use the beta endpoint, `client.beta().messages()`. The supporting classes, `BetaMcpToolset`, `BetaRequestMcpServerUrlDefinition` and `BetaContextManagementConfig`, are defined in `com.anthropic.models.beta.messages`:

```java
import com.anthropic.models.beta.messages.BetaContextManagementConfig;
import com.anthropic.models.beta.messages.BetaMcpToolset;
import com.anthropic.models.beta.messages.BetaRequestMcpServerUrlDefinition;
```

An MCP request combines `.addMcpServer(...)` with `.addTool(BetaMcpToolset.builder().mcpServerName(...).build())`, and context editing is set through `.contextManagement(BetaContextManagementConfig.builder()...)`.